**Only employees touch Claude on this AWS account: a coding helper and a staff assistant. Which usage answer fits in the Verification Portal, and is much riding on it?**

Select **Internal use**. It applies when the AWS account or Google Cloud project that you're linking to Anthropic serves assistants, coding help, or data analysis for you or your team, and both of your tools match.

The choice matters in two ways. Some access levels work only with **Internal use**, and once you've answered, changing it requires Anthropic support. If the account also backs something that people outside your business use, that is **Customer use**, even when it's free or the end users can't prompt the model. Companies with both uses should keep them in separate accounts.